**I'd love a recap of what came through our IT help channel each week. Would Claude Tag's recap miss the posts where nobody mentioned it?**

It can include them. Claude Tag can post a summary of the week's requests as a routine, a recurring job that runs at a time you give it, and the summary can cover posts that did not tag Claude as well as those that did. When you ask for the routine, add your time zone to the time. For instance, a request for a summary on Fridays at 4 pm should also say which time zone that 4 pm refers to.